A product security engineer asks an agent to assess several small C utilities, and every write-up comes back organized differently, which makes them hard to compare. The vulnerability detection agent in the Claude Cookbook (published April 22, 2026, built on the Python Claude Agent SDK for `claude-opus-4-7`) avoids this by putting one fixed Markdown schema into its prompt. A threat model describes what could go wrong with a system, who would do it, and which outcomes matter, independently of any specific bug. The recipe's version always has this title and these five headings:

```markdown
# Threat Model: <system name>
## 1. System context
## 2. Assets
## 3. Entry points & trust boundaries
## 4. Threats
## 5. Open questions
```

The engineer can embed the same outline in her first prompt and tell the agent to keep it when refining the draft. Running this against real code requires authorization to assess it.